The Claude Marketplace is open to companies in three ways. A company can publish a plugin, which connects apps, data and tools to Claude. It can list an agent or product. It can also join the partner network. The marketplace presents these options under the heading "Bring it to the Claude Marketplace."